While reading prompts from her school's policy assistant, Hannah finds the same paragraph pasted twice. It happens on narrow questions where the search turns up very little.

The Claude Cookbook's retrieval augmented generation guide (July 2024) recorded the cause of such a repeat. Its Python function `rerank_results` asks Claude for the indices of the most relevant documents. In the recorded Level 3 run, which used Claude 3 Haiku for generation and Claude 3.5 Sonnet as judge, one question had only 2 candidates while 3 were requested. The re-ranker replied "1, 0, 0", and the code parsed this as `[1, 0, 0]` without removing the duplicate. The function skips invalid and out-of-range indices but does not check for repeats.

Hannah can add her own order-preserving line before the guide's selection step:

```python
relevant_indices = list(dict.fromkeys(relevant_indices))  # added
reranked_results = [results[idx] for idx in relevant_indices[:k]]
```